Activity that violates Anthropic's policies can cost a verified security team some or all of its adjusted safeguards. On seeing such activity, Anthropic has three options: review the access, narrow it, or withdraw it. It can do so at any time, and the decision is in its sole discretion. These terms apply to access granted through the Cyber Verification Program (CVP).